**Q: Which systems does Claude for Manufacturing support as connectors? Just the list, please.**

Four, once they are connected: Microsoft 365, Oracle NetSuite, Infor M3 and Autodesk Fusion. Of these supported connectors, only Autodesk Fusion is declared in the plugin's `.mcp.json` file. The plugin's known-systems registry, a table in the `custom-connector` skill's `known-systems.md`, lists many more systems, such as SAP S/4HANA, Plex and Tulip, but each of those other rows is a `custom-connector` engagement. That includes Limble CMMS and Onshape, whose vendors publish their own MCP servers but which are still not among the four.